On the analysis machine of a river-monitoring project, a Python report writer used to reach the Claude API through the profile saved on disk. The machine has an `active_config` file, which names the active profile, and it also has workload identity federation variables set. Since the move to `anthropic` v2, the saved profile is no longer picked.

The ranking changed. With no credential passed in code, the Python v2 and TypeScript v1 SDKs place the federation variables ahead of the active on-disk profile. Python v1 preferred the active profile when `ANTHROPIC_CONFIG_DIR` was set or an `active_config` file existed, and TypeScript v0 put the active profile first as well.

To keep the profile in Python, set `ANTHROPIC_PROFILE` to its name. A profile named there ranks above the federation variables, though still below `ANTHROPIC_API_KEY` and `ANTHROPIC_AUTH_TOKEN`.